A backend engineer named Priya works in a HIPAA-ready API organization on Claude Platform, Anthropic's first-party API. Besides sending messages, her service needs to measure prompt size, look up available models and let Claude operate a screen. She wants to know whether these parts sit inside her company's Business Associate Agreement (BAA) with Anthropic.

On a HIPAA-ready API organization, five features beyond the Messages API are covered as Eligible Services: the Token Counting API, the Models API, the Org Management API, the Compliance API and Computer Use. The coverage has a condition: it applies under versions of the BAA accepted after 4/1/26. Priya therefore checks with her organization's Primary Owner when their BAA version was accepted before relying on it. The API's Computer Use is distinct from Claude Code Computer Use (beta), which the BAA does not cover.